**Q: I'm new to this setup and found a `modelOverrides` block in our Claude Code settings file. What is it doing?**

It tells Claude Code which Amazon Bedrock application inference profile to call for a given model version. Each key is a model version, and each value is the ARN of the profile to use for it. Here is an example with two Opus versions:

```json
{
  "modelOverrides": {
    "claude-opus-4-7": "arn:aws:bedrock:us-east-2:123456789012:application-inference-profile/opus-47-prod",
    "claude-opus-4-6": "arn:aws:bedrock:us-east-2:123456789012:application-inference-profile/opus-46-prod"
  }
}
```

With this in place, picking `claude-opus-4-7` in the `/model` picker makes Claude Code call Amazon Bedrock with the `opus-47-prod` ARN, and picking `claude-opus-4-6` makes it use the `opus-46-prod` ARN.